Giving a session a repository in self-hosted Claude Managed Agents takes two inputs at session creation: an access token and the HTTPS URL of the repository. Both belong in a resource of type `github_repository`, whether the code is on GitHub or on another allowed Git host. For attaching repositories and rotating tokens from your client, a self-hosted server accepts the same requests that the Accessing GitHub guide shows.